**Forum answer: "The Console form has no memory store option for my self-hosted environment"**

> I'm scheduling a Claude Managed Agents agent against a self-hosted environment. I can't find a way to attach a memory store in the deployment form. Is the combination unsupported?

The combination is supported. A scheduled deployment (the beta feature that starts agent sessions on a cron schedule) can attach memory stores when it targets a self-hosted environment. The Claude Console deployment form does not currently offer that option, so attach the store through the API or an SDK.

Before you write that request, check your other resources. `file` and `github_repository` resources require a cloud environment, so a self-hosted deployment cannot use them. If the task depends on either, point the deployment at a cloud environment.

Memory stores are optional, as are files, GitHub and vaults. Whatever you attach, the request must contain these parts:

- an agent configuration;
- an environment configuration;
- a `schedule` (`Schedule` in the C# and Go SDKs);
- one or more initial events of type `user.message` or `user.define_outcome`, which give each new session its work.

If you keep deployments as files for `ant apply`, write the instruction below the frontmatter, and that text becomes the `user.message`.

Self-hosting also bears on data retention. Scheduled deployments are not eligible for zero data retention (ZDR), and the single exception is self-hosted Managed Agents under Legacy ZDR. Sessions are stateful resources, and their transcripts persist until you delete them.